**Worked example: a deploy and a release note in one async tools session**

A user asks an agent to deploy, in a Claude Managed Agents session (beta, header `managed-agents-2026-04-01`) with async tools enabled, so the agent can work while tool calls are open. `deploy` is a custom tool that the client runs. Below is one possible order of the main stream events. `E1` is the ID of the call's event, and the client sends the two `user` events.

```text
agent.custom_tool_use      E1, deploy
session.status_idle        requires_action, event_ids: [E1]
session.status_running
user.message               "While that runs, draft the release note."
agent.message              the draft
session.status_idle        requires_action, event_ids: [E1]
session.status_running
user.custom_tool_result    E1
agent.message              the outcome of the deploy
session.status_idle        end_turn
```

At the first line the call is allowed, so the client starts the deploy and continues to read the stream.

The session then goes idle with `requires_action`, since nothing else is running while the tool works. `E1` is listed in this idle event and again in a later one. The client already started `E1`, so it ignores both. Acting on them would run the deploy again, and each call should run only once.

While `E1` is open, the client sends a `user.message`. The agent's draft comes back as an `agent.message` before the deploy has any result. That sequence is a way to check that async tools work, but it isn't promised: other orders are equally correct, so client logic must not depend on the reply preceding the result.

When the deploy completes, the client sends `user.custom_tool_result` for `E1`. The agent reports the outcome, and the session goes idle with `end_turn`.